Status `503` can come back from Plugins API requests made while a Claude Enterprise organization's customer-managed encryption key is unavailable. It is possible on any of the affected requests: reads and lists, archive downloads, plugin and version creates, served-version changes, and deletes of plugins in the library marketplace. It sits alongside the `400` responses that carry `cmek_key_disabled` or `cmek_key_network_blocked`. Once the organization restores its key, these outage effects are cleared.